# Briefing: where agentic coding is expected to spread

**Subject.** Anthropic's 2026 Agentic Coding Trends Report says the earliest wave of agentic coding helped professional software engineers work faster in familiar environments. Its Trend 5, "Agentic coding expands to new surfaces and users," describes the contexts it expects to open up in 2026.

**More languages.** The report predicts that language barriers will disappear. Support expands to less-common and legacy languages like COBOL, Fortran and domain-specific languages. Two results are expected: legacy systems can be maintained, and adoption barriers for specialized use cases are removed.

**More users.** New form factors and interfaces are predicted to bring agentic coding to non-traditional developers in fields like cybersecurity, operations, design and data science. The report points to Cowork, a tool designed for non-developers to automate file and task management, as a signal that the shift is already underway.

**More range per person.** An analysis of how different teams use AI found a consistent pattern, which the report labels "Everyone becomes more full-stack." People strengthen their core expertise with AI and also reach into adjacent domains. Its examples are security teams analyzing unfamiliar code, research teams building frontend visualizations of their data, and non-technical employees performing data analysis or debugging network issues. In the report's view, this challenges the assumption that serious development happens only in an IDE or that solving problems with code is limited to professional engineers with specialized tools.

**More viable projects.** A related forecast comes from Trend 3, which covers long-running agents that work autonomously for extended periods. The report predicts that the economics of software development will change: formerly non-viable projects become feasible, and agents working through backlogs systematically eliminate technical debt that accumulated for years. It also expects entrepreneurs to use agents to reach a deployed application from an idea in days instead of months.